**Q: When I parse results from Claude's Message Batches API, what outcomes must my code handle? And can one request see another's content?**

Each retrieved result carries a `result` field with one of four outcomes: the request `succeeded`, `errored`, was `canceled`, or `expired`. An `errored` result includes additional error information, which is where to look when deciding whether to fix or retry it.

Requests can't see each other. Every request in a batch is processed independently, with no data leakage between them. The same independence covers failures: one request going wrong doesn't affect the processing of the others. A single batch can therefore hold a mix of outcomes, so check each result individually.